**Q: Where does `CLAUDE_CONFIG_DIR` go for local sessions in Claude Desktop? I was going to drop it into my saved environment's variables.**

Skip the saved environment for this one. `CLAUDE_CONFIG_DIR` and `CLAUDE_CODE_TMPDIR` are exceptions to the normal way of giving variables to local Code tab sessions. Set them in one of the places you'd set a variable for a dev server:

- **macOS and Linux**: export the variable in your shell profile.
- **Windows**: add it to your user or system environment variables.
- **Any platform**: save it in the local environment editor, if you can open it. The editor opens from the gear icon on the environment selector's entry for your own computer.

Whichever place you use, quit and reopen Desktop afterward.